To check that a macOS Zoom Video SDK app does things in the expected sequence, trace it from the start. The SDK client or context is initialized and its event listeners are registered before anything else. Next the app gets a session token that its backend generates or supplies, then it joins and sets up media streams, and while the session is active it handles participant, media and control events. This sequence is step 3, Confirm Lifecycle Order, in the Zoom plugin for Claude's Video SDK macOS runbook.